Many product questions can be answered with no instrumentation at all when the underlying data is already being captured automatically. Rage clicks and dead clicks, which count as frustration signals, are part of that autocaptured data, as are console and network errors, form inputs, page views and ordinary clicks. This is the claim that the Claude marketplace listing for the Fullstory connector makes about Fullstory's autocapture.